`assigned_seat_count`, `pending_invite_count`, `daily_adoption_rate`, `weekly_adoption_rate` and `monthly_adoption_rate` are nullable fields in the Claude API's Get Activity Summaries response (`GET /v1/organizations/analytics/summaries`, Claude Enterprise plan, `read:analytics` scope). All five are null when the request is scoped to an RBAC group with `filter[]=rbac_group_id:{id}`. The seat and invite counts describe the whole organization, and the adoption rates are derived from those org-wide fields. Seat assignment has no per-group analogue.